# Worked example: review, pull request, and merge from an SSH session in Claude Code Desktop

Dana uses the Code tab of the Claude Desktop app with an SSH session, so Claude runs on a remote machine. Claude has just finished a change, and she wants it checked and merged.

Before committing, she enters `/code-review` in the prompt box. When the review completes, the findings arrive in the conversation as a **Code review** card, the form they take in local, SSH, and WSL sessions. She clicks **Walk through in changes**, which opens the diff view and moves through the findings one by one. The first finding is in the current diff, so it shows up at its line, and she clicks **Fix this one**. She disagrees with the second finding and dismisses it.

Next comes the pull request. Since the branch push and the `gh pr create` command both happen on the remote machine in an SSH session, Dana sets up `git` and the GitHub CLI (`gh`) there first. She verifies on that machine that `git push` works and that `gh auth status` reports her as logged in, and only then clicks **Create PR**.

The new pull request appears with its CI check status in the **Changes** card of the session details panel beside the chat. The **⋯** menu by its title offers **Auto-fix** and **Merge when ready**; in the earlier layout she would click **CI** on the session's status bar. The pull request is on github.com, lists her account as author, and belongs to a repository that allows auto-merge, so **Merge when ready** turns on. For any other pull request in an SSH or WSL session, she would enable auto-merge on GitHub.